**I regenerated my MCP Registry key with another algorithm. What now?**

*We replaced our old Ed25519 keypair with an `ecdsap384` one, and I was about to just rerun `mcp-publisher login` until it goes through. Is there a step in between?*

There is: update the published proof record before you retry. That record (`v=MCPv1; k=...; p=...`) still declares the old algorithm and public key, and the official MCP Registry (in preview) fails a login whose algorithm differs from `k=`.

Where you edit depends on the method. For DNS authentication, change the TXT record and allow for propagation and cached responses. For HTTP authentication, change the `mcp-registry-auth` file served under `/.well-known/`.

Since `--algorithm` defaults to `ed25519`, set it to `ecdsap384` for the new key, and check the published record against the fresh `Expected proof record:` output.